# Streaming with the Python tool runner

The tool runner in the `anthropic` Python SDK, found in the beta namespace as `client.beta.messages.tool_runner(...)`, is a helper that drives a Claude API tool-use conversation and calls your Python functions when Claude requests a tool. It can stream. Passing `stream=True` changes what the runner yields: each iteration hands back a stream for one turn, which you read event by event. After the events, `stream.get_final_message()` returns the accumulated message for that turn.

```python
# runner was created by client.beta.messages.tool_runner(...) with stream=True
for stream in runner:
    for event in stream:
        print(event.type)
    message = stream.get_final_message()
```

Tool inputs have their own switch. A function declared with `@beta_tool(eager_input_streaming=True)` has its input streamed as it is generated, which is called eager input streaming. It suits a tool that takes a large argument, such as the contents of a file.

Two endings that look like trouble behave quite differently. The first is tool input that cannot be parsed. The runner never passes such input to your function. A `ValueError` appears while you are iterating the per-turn stream, so the `try` block belongs around the whole `for ... in runner` loop. A handler placed inside the tool function would see nothing, since the function is not called.

The second is a text answer that gets cut short. It is simply the final message, and your code reads it through `get_final_message()` like any other.